**Worked example: scoring the sentiment of a customer comment with Claude**

Suppose you want three numbers for a piece of feedback: how positive, how negative and how neutral it is. A Claude Cookbook recipe on JSON extraction from April 3, 2024 solves this in Python with tool use, where Claude fills in the arguments of a tool you define and those arguments become your data.

The tool, `print_sentiment_scores`, has an `input_schema` that is an object with three `number` properties, all required. Each score's range of 0.0 to 1.0 appears in the text of its `description`.

```python
import json
from anthropic import Anthropic

client = Anthropic()
MODEL_NAME = "claude-haiku-5-5"

tools = [{
    "name": "print_sentiment_scores",
    "description": "Prints the sentiment scores of a given text.",
    "input_schema": {
        "type": "object",
        "properties": {
            "positive_score": {"type": "number", "description": "The positive sentiment score, ranging from 0.0 to 1.0."},
            "negative_score": {"type": "number", "description": "The negative sentiment score, ranging from 0.0 to 1.0."},
            "neutral_score": {"type": "number", "description": "The neutral sentiment score, ranging from 0.0 to 1.0."},
        },
        "required": ["positive_score", "negative_score", "neutral_score"],
    },
}]

text = "The product was okay, but the customer service was terrible. I probably won't buy from them again."
query = f"""
<text>
{text}
</text>
Use the print_sentiment_scores tool.
"""
response = client.messages.create(
    model=MODEL_NAME, max_tokens=4096, tools=tools, messages=[{"role": "user", "content": query}]
)

json_sentiment = None
for content in response.content:
    if content.type == "tool_use" and content.name == "print_sentiment_scores":
        json_sentiment = content.input
        break

if json_sentiment:
    print(json.dumps(json_sentiment, indent=2))
else:
    print("No sentiment analysis found in the response.")
```

The request sends four arguments to `client.messages.create`: the model `claude-haiku-5-5`, a `max_tokens` of 4096, the tool list and a single user message. The loop then looks for the first `tool_use` item whose name matches, keeps its `input` and breaks. If nothing matches, `json_sentiment` stays `None` and the fallback line prints.

For this mixed comment, `claude-haiku-5-5` returned `{"positive_score": 0.1, "negative_score": 0.7, "neutral_score": 0.2}`, giving the negative score the highest value.